**Verifying the auto mode update on a runner**

After making the auto mode changes on a Claude Code self-hosted runner, wait for it to be idle, restart it, and test that server-side checks are on. (With on-demand runners, start a session on a new runner rather than restarting.) A passing test leaves one gap: connection settings never copied from repositories to the runner go undetected. Watch the runner's log too, and act on the advice in any line containing `Claude Code started without`. Self-hosted environments are a public beta for Team and Enterprise plans.